**Cache diagnostics: the missed-token count**

Cache diagnostics, the Claude API feature that Anthropic announced in public beta on May 13, 2026, reports a quantity as well as a cause. Besides the `cache_miss_reason`, which shows whether the model, system prompt, tools, or messages changed from the previous turn, it reports how many tokens missed the prompt cache. According to Anthropic, this means that "finding the cause in a long prompt isn't guesswork."